`StringEquals` is the condition operator in a policy that blocks long-term Amazon Bedrock bearer tokens, the API keys that can call Claude without AWS request signing. The policy has one Deny statement per endpoint. In each, `StringEquals` requires that the endpoint's condition key equals `LONG_TERM`: the key is `bedrock-mantle:bearerTokenType` for `bedrock-mantle` and `bedrock:bearerTokenType` for `bedrock-runtime`. `Resource` is `*` in both statements. The effect is limited to use, so long-term tokens can still be generated while the policy is in place.